Agency staff running a website-audit agent have a macro that answers "yes, go ahead and split it up," since they must grant permission for parallel work on every client site.

An orchestration mode on Claude Platform replaces the macro with standing consent: permission that holds as long as the mode is on. It is granted in the orchestration tool's description, which tells the model to author and run a workflow for each substantive task without asking first. The Workflow tool in Anthropic's Python example words it this way:

```python
"Standing consent: while a system message confirms orchestration mode is on, that "
"opt-in is standing. Author and run a workflow for every substantive task by default, "
```

The confirming message is a mid-conversation system message, which needs a supporting model and platform. With the mode off, per-request opt-in returns. Fan-out multiplies token usage, so the agency saves the mode for audits worth the cost.